A memory store's description can be written as a paragraph rather than as a YAML value. In the file below, the frontmatter is the request body and the sentence underneath fills `description`:

```markdown
---
name: Review notes
---

Recurring issues and house-style decisions the reviewer has recorded between runs.
```

An environment's prose fills `description` too, an agent's fills `system`, and a deployment's becomes its first message, while prose for a vault is refused. This is the Markdown form read by `ant apply` (`ant` CLI 1.30.0 or later), which also takes YAML or JSON for every Claude API resource other than a skill.